Two retries of similar size got very different discounts in a patent translation service, and one got none although its token was accepted. The service caches long filings on Claude Fable 5.1 and resends refused requests to another model.

These results fit how Claude Platform sizes fallback credit, the beta feature (header `fallback-credit-2026-07-01`) that bills a retry's previously cached tokens as cache reads once the refusal's credit token is redeemed. The amount is measured on the prompt as the fallback model counts it, so the first model's count isn't the measure. It also has a ceiling: it never exceeds what the refused request read from its cache. A refused request that read only 20,000 tokens from cache earns at most 20,000. The amount can even be zero on a redeemed token, for instance when the fallback model's cache already holds the prompt, so a zero alone doesn't mean the redemption failed.